`session_id` and `error` tell apart the two outcomes of a deployment run, the record of one trigger attempt by a Claude Managed Agents (beta) scheduled deployment. On success, `session_id` points to the active session that was created (`sessionId` in Java, `sessionID` in PHP, `SessionID` in C# and Go). On failure, the run includes an `error` whose `type` gives the reason session creation was rejected. Examples are `environment_archived_error`, `agent_archived_error` and `session_rate_limited_error`.